Email IMAP Search Script is the name under which the email-agent demo in the anthropics/claude-agent-sdk-demos repository was first released. That initial release carried the version number 1.0.0 and was dated 2025-08-01. As its name indicates, the script searched email over IMAP, a protocol for accessing mail held on a server.